**Compatibility sheet: where scheduled deployments run and what they retain**

Scheduled deployments let a Claude Managed Agents agent begin sessions by itself on a cron schedule. This sheet collects the availability details to compare against an existing project.

**Release stage.** Beta. The beta header is `managed-agents-2026-04-01`.

**Platforms.** All three are at the beta stage:

- Claude API
- Claude Platform on AWS
- Claude Models on Google Cloud (Anthropic managed)

**Models, by family.** Twenty model IDs are supported:

- Fable: `claude-fable-5-2`, `claude-fable-5-1`, `claude-fable-5`
- Mythos: `claude-mythos-5-2`, `claude-mythos-5-1`, `claude-mythos-5`, `claude-mythos-preview`
- Opus: `claude-opus-5-6`, `claude-opus-5-5`, `claude-opus-5`, `claude-opus-4-8`, `claude-opus-4-7`, `claude-opus-4-6`, `claude-opus-4-5-20251101`
- Sonnet: `claude-sonnet-5-6`, `claude-sonnet-5-5`, `claude-sonnet-5`, `claude-sonnet-4-6`
- Haiku: `claude-haiku-5-5`, `claude-haiku-4-5-20251001`

Two of the IDs end in a date, `claude-opus-4-5-20251101` and `claude-haiku-4-5-20251001`, and the rest do not.

**Data retention.** The feature does not qualify for zero data retention (ZDR), with a single exception for self-hosted Managed Agents under Legacy ZDR. A session is a stateful resource, and its transcript remains stored until you delete it. A deployment that starts a session every day therefore accumulates transcripts unless they are removed.

**Quota.** The ceiling is 1,000 scheduled deployments, counted for each organization. An organization that needs more than that should contact Anthropic support.